Several HTTP clients or several JSON parsers in one codebase add attack surface without any functional gain, and Anthropic's "Zero Trust for AI Agents" guide observes that most large codebases pile up such duplicate libraries. To find consolidation worth doing, a team can give its lockfile to a frontier model and ask where dependencies overlap and how a migration would go. The guide describes this as a one-hour dependency-tree audit and says it often turns up worthwhile consolidation.